**Decision guide: should your Claude application use message threads?**

A message thread is a beta Messages API feature in which the server briefly retains a conversation and the client sends only each new turn. Four questions help settle whether it fits.

**Do your conversations grow long?** In an unthreaded loop, each turn re-sends the entire history, and the API repeats validation and tokenization on all of it. A thread confines most of that effort to the newest turn. If you run a long agent loop and want smaller requests with a lower, more stable time to first token, this is the case where threads help most.

**Is your model on the list?**

- Claude 4 versions: claude-haiku-4-5-20251001, claude-opus-4-5-20251101, claude-opus-4-6, claude-sonnet-4-6, claude-opus-4-7, claude-opus-4-8
- Opus, Sonnet and Haiku 5 versions: claude-opus-5, claude-opus-5-5, claude-opus-5-6, claude-sonnet-5, claude-sonnet-5-5, claude-sonnet-5-6, claude-haiku-5-5
- Fable: claude-fable-5, claude-fable-5-1, claude-fable-5-2
- Mythos: claude-mythos-preview, claude-mythos-5, claude-mythos-5-1, claude-mythos-5-2

**Which product's threads do you mean?** Message threads belong to the Messages API and are switched on with its `thread` parameter. Session threads belong to Claude Managed Agents and are a different feature.

**How is the data retained?** Message threads are not eligible for zero data retention (ZDR). The conversation, system prompt and tools in a thread sit in memory, encrypted under a server-managed key. They never reach durable storage, and the API deletes them no later than 1 hour after the thread was last used. Adopting threads has no effect on your use of other features that are ZDR eligible.